# Troubleshooting failed Python requests to Claude Models on Google Cloud (Anthropic managed)

This entry covers requests sent with the `AnthropicGoogleCloud` client of the Anthropic Python SDK, which calls the Anthropic-operated Claude API through a Google Cloud project.

**Symptom: HTTP 403.** Google Cloud sends this when the caller lacks permission. Two checks apply, both on the project being called. First, list the enabled services and look for `claude.googleapis.com`:

```bash
gcloud services list --enabled --project=my-project-id
```

Second, confirm that your account holds `roles/claude.user` or `roles/claude.admin`. When both checks pass, wait a moment and send the request again, since a fresh role grant or a newly enabled service can take a moment to apply.

**Symptom: HTTP 404 `not_found_error`.** The SDK client raises it as `NotFoundError`. It appears when your Anthropic organization has no access to the requested model, and also when the model ID doesn't exist at all. Because both cases look alike, begin by reading the `model` value in your code.

**Symptom: the client says the workspace ID is missing.** Set `ANTHROPIC_GOOGLE_CLOUD_PROJECT` and `ANTHROPIC_GOOGLE_CLOUD_WORKSPACE_ID` again, both of them, in the terminal that runs the script.

**Symptom: you aren't sure which project the request used.** Run `echo "$ANTHROPIC_GOOGLE_CLOUD_PROJECT"` in that terminal. The client reads the project ID from this environment variable. The project configured in gcloud may be another one, so it doesn't answer the question.

**Symptom: rate limits.** Contact Anthropic Support. Anthropic Support also handles Claude itself on this service, which includes models and API errors.